One agent run went off track on Tuesday, and platform administrator Olivia Ryan needs to know which shared notes it touched. Her current method is to download the memory store's whole history and search it for the run's ID.

The Claude API can do that filtering itself. The beta List Memory Versions endpoint has three optional query parameters that select versions by writer. `session_id` returns only versions written by that session, `api_key_id` returns only those written with the API key that has that ID, and `service_account_id` returns only those written by that service account (`svac_...`). For the bad run, Olivia uses the first:

```bash
curl "https://api.anthropic.com/v1/memory_stores/$MEMORY_STORE_ID/memory_versions?session_id=$SESSION_ID" \
    -H 'anthropic-version: 2026-10-21' \
    -H 'anthropic-beta: agent-memory-2026-07-22' \
    -H "Authorization: Bearer $ANTHROPIC_API_KEY"
```